To price a yearly maintenance plan, a freelancer who built a wedding-speech drafting site needs to know how much the service underneath might shift while the code stays the same.

The Claude API answers this through versioning. Each request names a dated version in the `anthropic-version` header, and for any given version Anthropic preserves existing input parameters and existing output parameters. What the site sends and reads today stays in place under that version.

Four kinds of change can still happen inside the same version. Anthropic may add optional inputs. It may add values to the output. It may change the conditions for specific error types. It may also add new variants to enum-like output values, meaning values drawn from a set of options, such as streaming event types. The freelancer budgets a little time for error handling and for parsing code that meets unfamiliar values.